Teams that check a feature's maturity before adopting it will see the same label, stable, wherever Claude reads images. That label applies on Microsoft Foundry, on both Google Cloud offerings (Claude Models on Google Cloud, Anthropic managed and Google managed), on Amazon Bedrock and Amazon Bedrock (bedrock-runtime), on Claude Platform on AWS, and on the Claude API. Those seven platforms are the supported homes of Claude vision, though three of them (the two Bedrock platforms and the Google managed offering) restrict images to base64.